**Why a tool runner's message list shrinks to one entry**

A message count that falls from 31 to 1, and later from 15 to 1, shows that an agent's history was swapped for a summary. A Claude Cookbook tutorial of November 24, 2025 recorded those two drops while an agent processed five support tickets. The lone surviving message each time contained text wrapped in `<summary></summary>` tags. The cause was SDK-based compaction, turned on with `compaction_control` on the beta tool runner (`client.beta.messages.tool_runner`) of the Anthropic Python SDK, version 0.74.1 or later. Opus 4.6 users are advised to use server-side compaction. Inside the `for message in runner` loop, the tutorial detected each event like this:

```python
messages_list = list(runner._params["messages"])
curr_msg_count = len(messages_list)
if curr_msg_count < prev_msg_count:
    compaction_count += 1
prev_msg_count = curr_msg_count
```